**Is it true there's a slash command that helps turn our pull requests into an eval set?**

Yes. `/eval-builder` can help a team build an eval set from its own PRs. It was in beta as of December 17, 2026, when Anthropic's article "The path to an AI-native SDLC: where and how to start" mentioned it. An eval set is a group of test cases that define correct results for your team. The article raises the command right after describing how Anthropic built its reviewer's eval set from past PRs that caused incidents, along with their reverts and fix-forwards.